Kenji builds control-room software for a small theater. The video from a remote stage manager has its own dimensions, and he wants it stretched to fill whatever space the window gives it.

The GTK with Cairo example in the Zoom plugin's Video SDK Linux guide (Anthropic's knowledge-work-plugins repository) does this in its draw handler, `on_draw`. It creates a Cairo surface from the converted RGB buffer with `cairo_image_surface_create_for_data`, using `CAIRO_FORMAT_RGB24` and a stride from `cairo_format_stride_for_width`. It reads the widget's allocated width and height, scales by their ratio to the frame size with `cairo_scale`, paints with `cairo_set_source_surface` and `cairo_paint`, and destroys the surface.

```cpp
cairo_surface_t* surface = cairo_image_surface_create_for_data(
    rgb_buffer_,
    CAIRO_FORMAT_RGB24,
    width_, height_,
    cairo_format_stride_for_width(CAIRO_FORMAT_RGB24, width_)
);

int widget_width = gtk_widget_get_allocated_width(widget);
int widget_height = gtk_widget_get_allocated_height(widget);

cairo_scale(cr, 
           (double)widget_width / width_,
           (double)widget_height / height_);

cairo_set_source_surface(cr, surface, 0, 0);
cairo_paint(cr);

cairo_surface_destroy(surface);
```